**Help desk reply: "Your report shows my Cowork task but not my Claude Code task"**

Hi Dana,

The report is built on the Compliance API session endpoints for our Claude Enterprise organization, and those endpoints treat your two cloud scheduled tasks differently.

Your morning Cowork task is visible because each run becomes a *remote session*, the category for Cowork sessions in the cloud, Claude Tag sessions started in Slack, and sessions in the new projects experience. The run has the same owner as the task, which is why it's filed under your name. We group the runs by `scheduled_task_id`, the field that identifies the task whose run started the session. The remote list endpoint supplies it together with owner, organization, status, timestamps, and `product_surface`.

Your nightly Claude Code task is missing because every run of it is a Claude Code cloud session. Neither the remote nor the local endpoints return those, unless the session belongs to a project in the new projects experience (beta coverage). For a run in such a project, we would look with the `project_ids[]` filter.

You also asked why the status column is blank for the Claude Code work on your laptop. Those are *local sessions*, and they have no `status`. Their list and retrieve endpoints give us the owner (`user.id` and email address), organization, workspace, `product_surface`, `created_at`, and `updated_at`.

One caution if you open the transcript of a Cowork run: remote transcripts don't include every message Claude received, and not every `user` message was written by a person. A turn labeled `user` isn't proof that you typed it.

Regards,
Platform support